**Q: I want a file picker in chat that browses the user's actual local disk. Do I have to learn a different widget system for that?**

The widget system stays the same. Anthropic's `build-mcp-app` skill describes an MCPB-packaged MCP app, which uses the same widget mechanism as a remote MCP app but runs the server locally inside an MCPB bundle. MCPB packages a local stdio server with its runtime so users can install it without Node or Python.

This shape suits widgets that must drive a local application. A file picker that browses the actual local disk is one of the skill's examples, and a dialog that controls a desktop app is the other. For packaging mechanics, `build-mcp-app` defers to the `build-mcpb` skill in the same `mcp-server-dev` plugin.